**Q: In the risk-assessment skill of Anthropic's Operations plugin, I'd expect technology shifts to count as a security risk, since it's all tech. Do they?**

They don't. The skill lists technology shifts under its Strategic category, together with market changes and competitive threats. Its Security category has a different set of examples: data breaches, access control failures and third-party vulnerabilities. Another category, Reputational, covers customer impact, public perception and partner relationships. Outside parties appear in two of these: a vulnerability at a third party is a security risk, while the relationship with a partner is a reputational one. Strategic, Reputational and Security are three of the skill's six categories, the others being Operational, Financial and Compliance.